**I was under the impression that on the cloud platforms the Anthropic Terraform provider only handles agents and their parts. Is anything else available?**

Several other types are. On both Claude Platform on AWS and Claude Models on Google Cloud (Anthropic managed), you can also use:

* Workspaces: `anthropic_workspace` and `anthropic_beta_workspace`
* External keys: `anthropic_external_key`
* OpenTelemetry destinations: `anthropic_telemetry_destination` and `anthropic_beta_telemetry_destination`
* `anthropic_compliance_settings`
* The `anthropic_models` data source

Rate limits are where the two platforms differ. The `anthropic_rate_limits` and `anthropic_workspace_rate_limits` data sources are listed for Google Cloud but not for AWS. Types whose names contain `beta_` call a beta API.